**Q: I want tiny camera nudges in my Zoom Meeting SDK app, so I was going to pass something like 2 or 5 to the remote camera's movement calls. The scale starts at zero, doesn't it?**

It starts at 10. The Zoom plugin's Windows Meeting SDK guide says that all movement methods on `IMeetingCameraHelper`, the remote Pan-Tilt-Zoom camera helper, accept a range from 10 to 100, with a default of 50. A higher value means faster or larger movement, so 10 is the low end for your nudges.

There are six methods: `TurnLeft` and `TurnRight` pan, `TurnUp` and `TurnDown` tilt, and `ZoomIn` and `ZoomOut` zoom.

```cpp
cameraHelper->TurnLeft(50);   // Pan left
cameraHelper->TurnRight(50);  // Pan right
cameraHelper->TurnUp(50);     // Tilt up
cameraHelper->TurnDown(50);   // Tilt down
cameraHelper->ZoomIn(50);     // Zoom in
cameraHelper->ZoomOut(50);    // Zoom out
```